**What should each log line start with when printing batch output?**

*My console fills up with Claude's answers from a message batch in C#, plus a few errors, and I can't tell which line belongs to which prompt. Any tips?*

Start every line with `item.CustomID`, the label you gave the request at submission, such as `"req-1"`. `ResultsStreaming` in the Anthropic C# SDK gives no ordering guarantee, so a line's position tells you nothing. Prefix both successes and errors:

```csharp
await foreach (var item in client.Messages.Batches.ResultsStreaming(batch.ID))
{
    if (item.Result.TryPickSucceeded(out var ok))
    {
        foreach (var text in ok.Message.Content.Select(b => b.Value).OfType<TextBlock>())
        {
            Console.WriteLine($"{item.CustomID}: {text.Text}");
        }
    }
    else if (item.Result.TryPickErrored(out var failed))
    {
        Console.WriteLine($"{item.CustomID}: {failed.Error.Error.Type.Raw()}");
    }
}
```

A line beginning `req-1:` then traces back to the request whose `CustomID` was `"req-1"`, whichever way it turned out.